**Files API and code execution: how the pairing works and when to skip it**

The Files API paired with code execution lets a Claude API application mount a large table or artifact rather than inline it. Claude computes over the file in the sandbox, and the answer alone enters the context. The pairing depends on there being something to extract or compute. Without that, the sandbox round-trip only adds tokens. A second cost applies as well: sandbox container time is billed hourly once a free allowance has been used up.